**Q: Admin confirmed `strictPluginOnlyCustomization` lists `hooks`. How do I get my skill's `allowed-tools` working again?**

Under that managed setting, a personal or project Claude Code skill that declares `hooks` in its frontmatter loses its `allowed-tools` pre-approval (apart from certain exempt skills), so Claude no longer gets those tools prompt-free through the skill. You have two options.

The simpler one is to remove `hooks` from the skill's frontmatter. That costs you nothing while the setting is in force, because the skill's hooks don't run under it anyway.

If the hooks matter to you, move the skill into a plugin and install that plugin from a marketplace.